**Rows 8 and 9 of the Security posture decision table**

Both rows give Expected in the Compliance API's daily check, for an `attested`, `changed`, or `renewed` activity whose endpoint entry has a `null` `attestation`. Row 8 covers `control_failed`, where `status` is `failed`, any status the automatic check gives, or `not_attested` from the end date (`review_date`, in UTC) on. Act once when `status` leaves `failed` from the end date on. Row 9 covers `accepted_risk`, where `status` is `passed`, `matches_profile`, or `exceeds_baseline`. Store a placeholder, a stand-in record kept apart from stored activities.